The PEP 668 `externally-managed-environment` error can stop `pip install` when you set up the Python SDK's beta client for Claude Platform on AWS. It can occur on macOS with Homebrew Python and in other externally managed Python environments. The fix is to create and activate a virtual environment before installing `anthropic[aws]`.

```bash
python3 -m venv .venv && source .venv/bin/activate
pip install -U "anthropic[aws]"
```